**I'm new to SumUp and honestly can't tell which of its integration options I need. Do I have to work that out before I use the SumUp plugin for Claude?**

No, choosing is part of what the plugin helps with. The SumUp plugin for Claude includes a decision framework meant to help developers pick the right integration path. Its marketplace listing names three situations that the framework addresses. You might be building an in-person point-of-sale (POS) app that uses card readers. You might be embedding an online checkout widget. Or you might be orchestrating payments on the server through an API. Ask Claude for help with the SumUp integration you want, and the plugin is designed to identify the path that fits.